**Q: I used to be halfway through reading a permission prompt in Claude Code when a new one popped up over it. Has that been sorted out?**

Mostly, yes. Claude Code 2.1.287 changed waiting permission prompts to show oldest first, so a new prompt no longer covers the one you're reading. It takes its place behind the earlier requests.

One exception remains: prompts with a countdown still open on top. If several requests stack up, you can also see how many there are, because the previous release, Claude Code 2.1.286, added a count such as "2 of 5" to the permission prompt.